**I'm prototyping a research helper on the web, though it may end up in Slack. Will I have to rewrite the backend?**

Start from the research analyst quickstart for Claude Managed Agents (beta) and the handler carries over. That app is a browser chat built with Vercel's Chat SDK, and every conversation in it is backed by a single persistent session, the running agent instance that holds the transcript and runs tools in a sandbox. To change the chat surface, you swap the Chat SDK adapter, and the same handler then serves Slack, Teams, Discord or WhatsApp. The code is in the `managed-agents/chat-sdk` folder of the `anthropics/claude-quickstarts` repository.